The Activity Feed on Claude Platform on AWS is read with an HTTPS `GET` request signed with your AWS credentials, not with a Compliance API key. The feed is the part of the Compliance API that carries Access Transparency's `anthropic_access` events. The request has these parts:

* **Host:** `aws-external-anthropic.{region}.api.aws`
* **Path:** `/v1/compliance/activities`
* **Header:** `anthropic-version: 2023-06-01`

Replace `{region}` with the region of one of your workspaces.